Project tags, a beta feature for claude.ai projects, are affected by an upgrade in two ways. First, the upgraded project in the new projects experience normally receives the tags of the classic project it came from; the exception is a project upgraded on or before November 30, 2026, which might need its tags added again. Second, the classic project's tags still apply to some usage: chats and sessions that started before the upgrade continue to count under the classic project and its tags.